The `health.check_interval` setting controls the frequency of a credential check made by a self-hosted Claude Managed Agents server. In that check, the server asks the Claude API whether its credential for model calls is valid. With the setting unchanged, the check happens at startup and repeats every 60 seconds. It takes place when the Claude API is the inference provider (the service answering model calls), and it runs no inference.